Cutting plans for a cabinet shop have to fit dozens of parts onto plywood sheets while respecting grain direction. The shop's Rust developer wants Claude to reason first and to work hard at it, and expects a single switch for both.

There are two. In the Claude API Rust SDK (the `anthropic` crate, in beta), `MessageCreateParams` has `.thinking(...)` for extended thinking, the reasoning before an answer, and `.output_config(...)` for the effort level. Effort is set on `OutputConfig`, separately from the thinking config:

```rust
use anthropic::types::messages::{EffortLevel, OutputConfig, ThinkingConfigAdaptive};

let params = params
    .thinking(ThinkingConfigAdaptive::new())
    .output_config(OutputConfig::new().effort(EffortLevel::High));
let message = client.messages().create(params).await?;
```

Here `params` is the request built with `MessageCreateParams::new`. The accepted thinking and effort settings depend on the model, so check them for the chosen model and again after changing it.